# Troubleshooting: magic link and sign-out activities in the Compliance API

These entries cover results from `GET /v1/compliance/activities`, the Compliance API activity feed. A magic link is a sign-in link that a user receives by email.

**My query shows sign-ins but no failed attempts.**
Magic link sign-in is spread over three activity types, and a filter returns only the types that it names. `magic_link_login_initiated` means that a user requested the sign-in email, `magic_link_login_succeeded` means that a user signed in with it, and `magic_link_login_failed` means that an attempt failed. Add each type that you need to `activity_types[]`.

**`auth_method` is missing from a successful sign-in.**
On `magic_link_login_succeeded`, this field reports the method that the user authenticated with. It is optional, its value is "magic_link", "unspecified" or null, and activities recorded before the field was introduced may lack it.

**`mfa_method` is null. Did the user skip the second factor?**
A null does not say that. The field reports the second authentication factor performed during the login and takes "not_used", "unspecified" or null. Null means that the second-factor status is not recorded on this event. That happens, for example, when authentication was delegated to an external identity provider and Anthropic cannot see any second factor, or when the event is one step of a multistep login whose MFA (second-factor check) is reported on another activity. Like `auth_method`, the field may be absent on activities that predate it.

**I cannot find a separate type for signing out everywhere.**
The `user_logged_out` activity, returned as a `UserLoggedOut` object, covers both cases: it records that a user signed out of one session or of all sessions.